Effort, the Claude API's `output_config.effort` parameter for scaling thinking and tool-call depth on models that expose it, is a real tradeoff on long-horizon coding. Each step down in Anthropic's published runs gave up a few points of pass rate, in single digits, and lowered cost per task substantially. At the top of the range, the highest settings bought little while costing a large multiple more. Those runs indicate direction and rough size; the figures differ by model and shift with new releases.